**Two people, one custom role, opposite results**

*Dana and Luis both hold our "Research" role. Inference hooks treat them differently whichever Inspect option I pick. Bug?*

Compare what each person is set to. In Claude Enterprise Inference hooks, an assigned role affects inspection only for members set to **Custom roles**. Suppose Dana is set to **Custom roles** and Luis is set to **User**:

| **Inspect** setting | Dana | Luis |
| --- | --- | --- |
| **Everyone except excluded roles**, Research excluded | Not inspected | Inspected |
| **Only selected roles**, Research selected | Inspected | Not inspected |

Luis's assignment is ignored in both modes. The same applies to a member set to **Owner** or any other role besides **Custom roles**.